Deployment and evaluation treat a declined ticket differently in Anthropic's Python ticket routing example for the Claude API. The deployed function raises an error, while the evaluation function logs a miss and lets the remaining test cases proceed. Since some refusals are billed, the token usage is included in the result even then. The branch is triggered by a `stop_reason` of `"refusal"` and returns empty strings, `False` and the usage:

```python
if message.stop_reason == "refusal":
    return "", "", False, usage
```